**Does adding `diagnostics` change the eligibility of a cached Claude request?**

*Our prompt caching is fine as it is. If I add `diagnostics` while debugging, what extra gets kept?*

One artifact: a fingerprint made of cryptographic hashes and token-count estimates, retained briefly so that it can be compared against the next request. Cache diagnostics on `/v1/messages` is rated "Yes (qualified)" for zero data retention (ZDR), meaning that a bounded technical artifact is kept for a short time. It is not HIPAA eligible.

Prompt caching alone is fully eligible for both ZDR and HIPAA readiness. It holds KV cache representations and cryptographic hashes in memory for the cache's time to live (TTL) and promptly deletes them after expiry. Your prompts and Claude's outputs aren't stored by either feature.